Farah, a data engineer, was given the address of her company's LLM gateway, which serves `/v1/messages`. She knows the gateway relays traffic to a cloud provider and expects Claude Code to detect that and adjust its requests.

A gateway serving that endpoint speaks the Anthropic Messages format, and she connects Claude Code to it with one variable:

```bash
export ANTHROPIC_BASE_URL=https://gateway.example.com
```

Her expectation doesn't hold, though. With `ANTHROPIC_BASE_URL` set, Claude Code treats the gateway as the Claude API and can't tell which upstream the gateway forwards to. It sends its full capability set even if the upstream is Amazon Bedrock or Google Cloud's Agent Platform. If those requests don't suit the provider, Farah should raise it with the gateway operator, because bridging that difference is the gateway's job.